A tester on a webinar-hosting team drags the corner of the Windows app to enlarge it and reports that the video area no longer fits the window. The Zoom plugin's Custom UI example for the Zoom Meeting SDK (anthropics/knowledge-work-plugins) warns about this: call `Resize()` on the video container when the window resizes, or the D3D surface won't match the window. The container, an `ICustomizedVideoContainer`, holds the SDK-rendered video. The example re-lays out its elements in response to `onLayoutNotification` and `WM_SIZE`, and its `LayoutVideoElements()` function starts by resizing the container to the window's client area:

```cpp
RECT clientRect;
::GetClientRect(hMyWindow, &clientRect);
pVideoContainer->Resize(clientRect);
```

After that, the function repositions the active speaker and gallery elements with `SetPos()` using the new width and height.